Worried that `README.md` and the CI workflow files might be uploaded as agents, a developer on an astronomy-club newsletter tool copies the resource files into a temporary folder before every deploy.

The copying step can go. When `ant apply`, the `ant` CLI command that manages Claude API resources from files, walks a directory, it looks for a top-level `type` field, a resource directory such as `agents/`, or a file name that starts with the kind. Files that match none of these rules, such as READMEs and CI configuration, are skipped:

```bash
ant apply .
```

Naming such a file on the command line changes the outcome. An unmatched Markdown file is treated as an agent, so `ant apply README.md` would apply the README as one. An unmatched YAML or JSON file is an error when named.